The security team at a manufacturer has hundreds of Claude plugins and two reviewers. It needs a rule that picks the ones deserving a look.

The Plugins API for Claude Enterprise returns the fields for that rule on each plugin: `reach`, a summary of how far the served version reaches, and `content_scan`, its scan result. Flag a plugin when any of these holds:

- `reach` is `remote`, as with a plugin that declares an MCP server or a CLI.
- `content_scan.assessment` is `warn`, `fail`, or `unknown`.
- `content_scan.status` is `errored`. An errored scan has no `assessment`, so the previous test would miss it.

Dropping `warn` to shorten the queue has a cost. A failed scan that was allowed in claude.ai can be reported as `warn`, and nothing in the response marks it. Omit `warn` only if the team accepts every failed scan allowed there.